Fewer permission prompts interrupted Claude Code users of auto mode after July 22, 2026. With version 2.1.218, three checks stopped opening dialogs in auto mode: dangerous-rm, background-`&` and suspicious-Windows-path. Plan mode with auto also quit prompting for Bash commands whose read-only nature the static analyzer could not prove. The commands were still evaluated, and the decision in each case passed to the auto-mode classifier.